On Monday morning, an administrator at a recruitment agency changed the rule for Slack guests across a whole workspace. Nothing seemed to happen. After lunch a recruiter wrote to Claude in a candidate-sourcing channel, and the session she had been using ended.

The timing matches how the Claude Tag API, a beta for Claude Enterprise organizations only, treats `guest_policy` at workspace level. This setting controls what Claude does while a Slack guest is in a channel. A change sent with Update Slack Workspace ends no session right away. In any channel that inherits the workspace's policy, though, a session can end the next time it receives a message.

A change made directly on a channel behaves differently: it can end that channel's running sessions in the background. For the workspace case, the agency's announcement should tell staff that the effect may arrive with their next message.